**How do I tell whether the build-variance check applies to my Claude app's eval at all?**

Look for a random generation step between the thing you edit and the thing you score. If the prompt you're tuning builds a memory store, a retrieval index or a synthesized corpus, and the eval then scores reads against that product, the check applies. Build variance is how much the score shifts when the same prompt generates the artifact again. Measure it before round 1 of the hill-climb, the loop of editing and re-running a fixed eval. Leave the prompt unchanged, rebuild the baseline artifact two or three times, and score every build in the same way. The differences among those scores come from the build step and not from any edit.